**Q: Which Claude Code settings change how the terminal looks and scrolls? I want different colors, plain code blocks, and no accelerated scrolling.**

Four keys handle this. `theme` picks the interface color theme, and it can be a built-in theme or a custom one. `syntaxHighlightingDisabled` turns off syntax highlighting in diffs and code blocks, which gives you the plain look. `tui` chooses between the fullscreen terminal renderer and the classic one. For scrolling, `wheelScrollAccelerationEnabled` can turn off mouse-wheel acceleration in fullscreen rendering.

Each of these Claude Code settings can go in any settings file: user (`~/.claude/settings.json`), project (`.claude/settings.json`), local (`.claude/settings.local.json`) or managed.